Before any session can run in Claude Managed Agents (beta), there must be a saved configuration for it to reference. A new integration therefore begins by sending that configuration to `POST /v1/agents`, the operation called CreateAgent. Only after the agent exists does the integration send `POST /v1/sessions`, called CreateSession. The sequence holds for every flow. Using the Go SDK, the two calls in order are `client.Beta.Agents.New` and `client.Beta.Sessions.New`; the Python and TypeScript SDKs call them `client.beta.agents.create` and `client.beta.sessions.create`.